Security teams looking for the complete architecture behind Claude's agentic work on Claude Enterprise can find it in the security best practices guide on the Anthropic Trust Center. According to Anthropic, those teams get central visibility and controls because the work all runs in a single Anthropic-managed environment. That design belongs to the unified Claude experience, the combination of chat and Cowork.